Nothing in the builder chain below mentions a response format, yet the Claude API request for Claude Opus 5.6 goes out with `output_config.format` filled in:

```rust
let params = MessageCreateParams::builder()
    .model(Model::ClaudeOpus5_6)
    .max_tokens(1024)
    .messages([question])
    .build();
let response = client.messages().parse::<Invoice>(params).await?;
```

The Claude Rust SDK supplies that field itself, using a transformed version of the schema for `Invoice`, a struct deriving `JsonSchema` and `Deserialize`. The choice of structured output type is made at the call site, between the angle brackets of `parse::<Invoice>()`.